The clinical-trial-protocol skill in Anthropic's anthropics/healthcare repository gives specific instructions for several Schedule of Activities rows. The physical exam is complete at baseline and final visits and directed at interim visits. Height is measured at screening only. Performance status uses the ECOG/Karnofsky scales. Pregnancy testing for WOCBP, women of childbearing potential, is by serum at screening and by urine at visits. Disease assessment imaging is CT/MRI/PET per the RECIST criteria.